Only a project's own tags, the labels set on a claude.ai project, count in the Usage and Cost Analytics API's reports by project tag, a beta feature for Claude Enterprise. Usage that happens outside a project therefore has no tag value, even when its chat or session carries a tag. The spend by project or tag page in claude.ai works differently, since its totals include tags on chats and sessions. Including chat and session tags in an API report is a separate option.